**I've followed MCP auth work for a while and always called it "the Auth working group". Did SEP-1302 keep it that way?**

No, it suggested splitting it. In the migration path proposed by SEP-1302 (created 2025-08-05) for Model Context Protocol (MCP) governance, the Steering Auth group became an Interest Group, meaning a discussion-focused group, plus several deliverable-focused Working Groups: client-registration, improve-devx, profiles and tool-scopes. Two other Steering groups were also marked as Interest Groups. One was Security, perhaps accompanied by a Security Best Practices Working Group, and the other was Transports. These assignments were suggestions for the groups to confirm after approval. The SEP is Final and serves as a historical record that does not show later changes.